**The `/project` command in Claude Code**

`/project` names the claude.ai Project under which the current Claude Code session's usage is reported. Give it either the Project's address or its ID:

```text
/project https://claude.ai/project/4b1d7e2a-9c3f-4e8a-b6d1-2f5a7c9e0b13
```

Typed with no argument, `/project` shows which Project is current. The command needs Claude Code v2.1.345 or later, feature-flag fetching, and a session that is able to send a Project to Anthropic. It is offered on Enterprise plans, depending on the organization's data and compliance setup.